**We use spire-controller-manager and never customized our IDs. What format will my Anthropic rule be matching against?**

By default, the `ClusterSPIFFEID` resource in spire-controller-manager emits `spiffe://<trust-domain>/ns/<namespace>/sa/<service-account>`. A service account called `worker` in the `inference` namespace of `prod.example.com` becomes `spiffe://prod.example.com/ns/inference/sa/worker`, and that string can go straight into `subject_prefix` on your Claude API federation rule.

If you later add VMs or bare-metal hosts, a common scheme for those is `spiffe://<trust-domain>/host/<hostname>/<service>`. Both layouts are conventions, because operators define SPIFFE ID paths. Check what your own registration entries use and write `subject_prefix` against that scheme.